**Federation tokens scoped only to `org:admin` in Terraform**

A federation token whose single OAuth scope is `org:admin` is tied to a workspace, yet the Anthropic Terraform provider doesn't let you pin that workspace with `workspace_id`. A login with the same lone scope has no workspace tie at all. The federation token's tie matters for organization webhooks: it can manage them only when its workspace is the organization's default workspace.